**Questions from a Messages API developer moving to Claude Managed Agents**

*I already use async tools in the Messages API. Is this the same mechanism?*

No. The two features share a name and divide the work differently. With the Messages API, your own code informs the model that a call hasn't finished, then delivers the result later. With Managed Agents, the server takes over that job, and a call receives at most one result.

*What do I gain in a Managed Agents session?*

The agent no longer stands still while tool calls are open. It can continue its work and respond to the messages you send. In a session without async tools, nothing else happens until the calls have their results.

*Can I try them on the session I have open now?*

Only if that session was created with them. The `async_tools` setting is accepted at session creation, and no later session update turns it on. It is equally permanent in the other direction: a session that started with async tools keeps them. To compare both behaviors, create two sessions.

*What does it cost me?*

There are three things to weigh. Your client has to answer tool calls differently than it does in a session without async tools. An approval, meaning a tool call that waits for someone to allow or deny it, pauses that single call while the agent remains free to continue. Runtime and token cost can also go up.